Different failures of a Claude fast mode request call for different reactions. A rate-limited fast request should be repeated without `speed`, a status error under 500 should propagate, and a server or connection failure deserves a limited number of resends. The Anthropic Python SDK distinguishes these through `RateLimitError`, `APIStatusError` and `APIConnectionError`, which the helper `create_message_with_fast_fallback` catches, with three as its attempt bound:

```python
client = anthropic.Anthropic()


def create_message_with_fast_fallback(max_attempts=3, **params):
    try:
        return client.with_options(max_retries=0).messages.create(**params)
    except anthropic.RateLimitError:
        if params.get("speed") == "fast":
            del params["speed"]
            return create_message_with_fast_fallback(**params)
        raise
    except (anthropic.APIStatusError, anthropic.APIConnectionError) as error:
        if isinstance(error, anthropic.APIStatusError) and error.status_code < 500:
            raise
        if max_attempts > 1:
            return create_message_with_fast_fallback(
                max_attempts=max_attempts - 1, **params
            )
        raise


message = create_message_with_fast_fallback(
    model="claude-opus-5-5",
    max_tokens=1024,
    messages=[{"role": "user", "content": "Hello"}],
    speed="fast",
)
```